**Q: Which Claude Code version and login should I use to test file uploads and downloads on my connector?**

Use the newest version from the `latest` release channel. The exception is when Anthropic gave you a version to test with: install that version, turn off auto-updates, and start it in your terminal.

Sign in with the Claude account that you added the connector to, and make sure no API key is set. Then quit and start an interactive session in a new terminal. The session must not be in plan mode or Don't Ask mode. You also need the connector added from a published Connectors Directory listing with approved hosts, and an account that has file transfers, which use the experimental `io.modelcontextprotocol/files` MCP extension.